**Trace headers are still sent although the environment turns them off**

A deployment sets `ANTHROPIC_OPEN_TELEMETRY_PROPAGATION=false`, but its Anthropic Python SDK client keeps sending trace context headers. Look at how the client is constructed:

```python
client = Anthropic(open_telemetry={"conversation_id": "conv_42"})
```

Because tracing settings were supplied in code, the environment variables are overridden as a whole, and `propagation`, which the dict leaves out, takes its default of on. This applies to any nested key omitted from `open_telemetry`. Other languages behave alike through `openTelemetry` (TypeScript, Java, PHP), `OpenTelemetry` (C#), `option.With…()` (Go) and `.open_telemetry()` (Rust).